**Q: My Next.js app also depends on `@anthropic-ai/sdk`. I expect the claude-automation-recommender skill to flag Puppeteer for the frontend. Is that how its detection table works?**

No, it points to Playwright MCP. In the quick-reference detection patterns of the skill, which belongs to the claude-code-setup plugin, React, Vue or Next.js suggests Playwright MCP, and Puppeteer MCP has no row in that table. MCP (Model Context Protocol) servers connect Claude to external tools, and Playwright MCP is the one described as best for frontend projects needing browser automation, testing or screenshots. Your other dependency matches a different row: `@anthropic-ai/sdk` suggests context7 for Anthropic docs. Popular npm packages in general also suggest context7, the server that, according to the skill's reference, lets Claude fetch live documentation instead of relying on training data.